Files from a Claude Tag session in a self-hosted environment stay on the runner even after Anthropic's copy of the session is deleted. A runner can clean up most of them itself at the end of each session, though it leaves the repository clones it reuses and the copy of Claude's memory in place. To get that cleanup, start the runner with the `--remove-session-state` flag.